Reddit MCP Buddy, a Claude marketplace plugin for browsing Reddit in Claude Desktop, is recommended by its listing for five kinds of work. They are market research and trend analysis, community sentiment monitoring, content discovery and curation, user behavior analysis, and real-time discussion tracking. The listing groups these under the heading "Perfect for."